Diego designs iOS apps and keeps his projects in the Documents folder of a Mac in the office. From home he connects Claude to that Mac over SSH, and the project folder turns out to be closed to the session.

The cause is macOS itself. When Claude Desktop users reach a macOS host through Remote Login for an SSH remote session, macOS closes the Desktop, Documents, and Downloads folders to SSH sessions. The recommended setup is to keep projects out of those three folders, so Diego can move his work elsewhere on the Mac. The exception is a host whose administrator gives all remote users full disk access, which opens those folders to SSH sessions.